`route(input: str, routes: dict[str, str]) -> str` is the sample Python routing function in the December 2024 Claude Cookbook notebook "Basic workflows". Its `routes` argument maps route names to specialized prompts. The function makes two LLM calls through the `llm_call` helper. The first is a classification call whose selector prompt offers `list(routes.keys())` as the options. The second processes the original input with the chosen prompt:

```python
selected_prompt = routes[route_key]
return llm_call(f"{selected_prompt}\nInput: {input}")
```

`route_key` holds the route name picked by the first call. The function is sample code and is not intended for production.